Before launch, a concert-ticketing startup lists what could go wrong when Claude writes event blurbs during an on-sale rush: a dropped connection, too many calls at once, a server hiccup. One engineer proposes installing a package that repeats failed calls.

The Anthropic TypeScript SDK (`@anthropic-ai/sdk`) already retries with no setup. By default, it repeats a failed Claude API request up to two times, which makes three attempts in all. This applies to certain errors: connection errors, timeouts, 408 Request Timeout, 409 Conflict, 429 Too Many Requests, and 5xx server errors. A plain `new Anthropic()` client therefore covers all three worries on the startup's list. If the engineer wants a different count, the `maxRetries` option changes or disables retries, and an `x-should-retry` response header overrides the status when present.